**Linking Cowork events to trace spans**

To correlate Cowork's OpenTelemetry events with a session's trace spans from end to end in an observability backend, the events need `trace_id` and `span_id`. On third-party deployments of Cowork, events produced during prompt processing carry both once trace export is switched on. The setting that does this is `otlpTracesEnabled`, which is in beta.